**Q: Can someone walk me through the precedence? Workspace default, allowed list, request parameter: which one wins on a Claude Messages API call?**

The inference geo, meaning the geography where the model runs, gets resolved like this:

1. If the request omits `inference_geo`, the workspace's `default_inference_geo` is used. That default must itself be one of the workspace's `allowed_inference_geos`.
2. If the request sets `inference_geo` to a geo on the allowed list, the request's value overrides the default.
3. If the request names a geo that is missing from `allowed_inference_geos`, the API answers with a 400 error.

So the request beats the default, and the allowed list limits both. In a workspace that allows only `"us"`, for instance, a call with `inference_geo="global"` fails.